Four design dimensions, namely typography, color and theme, motion, and backgrounds, are covered by one prompt of about 400 tokens that Anthropic wrote to improve Claude's frontend output. For type, the instruction is to pick fonts that are beautiful, unique and interesting and to stay away from generic ones such as Arial and Inter. The prompt is wrapped in the tag `<frontend_aesthetics>` and appeared in Anthropic's article "Improving frontend design through Skills," dated November 12, 2025.